Three people at a conference table compare their backlogs. A utilization manager at an insurer reviews requests to approve treatments in advance. A founder needs a study plan for a new medical device. A network director must answer one question across hundreds of agreements.

Each task maps to a skill in the Claude for Healthcare plugin, from the GitHub repository anthropics/healthcare:

- prior-auth automates payer review of prior authorization (PA) requests. It is described for the payer's side, which is the utilization manager's position.
- clinical-trial-protocol generates clinical trial protocols for medical devices or drugs, so the founder's device is within its scope.
- contracts answers a question across a corpus of contract documents with verified citations, which is what the director needs.

All three people would install the same plugin, `healthcare@healthcare`.